`MCP_SDK_GENERATION=v1` no longer selects a separate v1 MCP client in Claude Code, because that client is removed as of version 2.1.323. The setting was changed to run the v2 MCP client in a compatibility mode. According to the changelog, the mode has two traits: it uses the earlier handshake, and it relaxes the OAuth sign-in checks.

```
MCP_SDK_GENERATION=v1
```